**Inside and outside the supplier RFQ package**

The supplier-quote-request skill, part of the Claude for Manufacturing plugin, assembles a request for quote (RFQ) package that a buyer releases to suppliers. The package holds the cover request, the technical package at the verified revision, quantities and the demand picture, the buyer's own delivery requirements (first article date and production schedule), quality clauses, commercial terms, and the response schedule with the mandated bid format. It is a controlled document, so it uses the plant's own template and never the house style. It appears in the reply between delimiters even when a file copy is also saved:

```
=== SUPPLIER RFQ PACKAGE — SENDABLE ===
…what the supplier receives, and nothing else…
=== END ===
```

Everything internal stays outside that block. The incumbent supplier's unit price, PO number and totals are read for the buyer's comparison only; the skill's reasoning is that inside a package they hand every bidder the number to land just under. A target price is refused, with the reason given. The candidate supplier list, the single-source finding, the figures block and the missing-items list are internal too.

The missing-items list tells the buyer what is absent, why it matters, where it should have come from, and which search failed to find it. An empty document search is reported as "not found by search", which does not prove that the document does not exist.

An outbound document check enforces the boundary. The block is read alone and rejected if it contains any unit price, PO number or total from purchase-order history, any other supplier's name, a target price, or any rate value from an `MFG_*` variable or the plant profile.